**Worked example: switching a Claude Team plan to annual billing partway through a month**

Priya is the Primary Owner of a Claude Team plan that her design studio pays for monthly. Partway through a month that is already paid for, the studio decides to move to annual billing. Her business partner asks two things before she makes the change: what it will cost, and whether the remaining days of the current month are lost.

She begins on the /upgrade page and clicks the "Switch to Annual plan" button. This page is one of two routes open to an Owner or Primary Owner, the other being the Billing settings.

A confirmation screen appears and displays the total cost of the upgrade from monthly to annual billing. That answers the first question, and Priya reads the figure to her partner before confirming anything. They agree to go ahead, and she confirms the subscription.

The studio's annual Team plan starts immediately. It does not wait for the month in progress to run out.

Her partner's second question concerns those remaining days. When a Team plan moves from monthly to annual billing, any unused time on the previous monthly plan is credited. The studio therefore receives a credit for the part of the monthly plan that it had not yet used when the annual plan began.